The AskUserQuestion HTML previews demo lives in the `ask-user-question-previews` folder of the anthropics/claude-agent-sdk-demos repository. It is a TypeScript application that shows HTML previews working with `AskUserQuestion`, the Claude Agent SDK tool through which Claude asks the user clarifying questions. By default, a person answers such a question by picking among text labels. The demo adds a rendered HTML fragment to options, which lets the person look at a choice before committing to it.